**An order number from turn three that may be invented by turn forty**

A long-running agent looks up an order number early on, and the tool result holding it is later cleared from context. Asked for the number afterward, Claude Sonnet 5.6 might call the lookup again, or it can produce a made-up value, as Claude Sonnet 5.5 also can. Test that the agent keeps the results that later steps depend on. The clearing comes from the context editing feature `clear_tool_uses_20250919`, which gives Claude 5.5 and earlier models advance warning but gives Claude Sonnet 5.6 none.